**Holding cross-session messages in Claude Code**

*Want to know when another Claude Code session of mine sends something, but don't want Claude receiving it. Config?*

Add this to your Claude Code `settings.json`:

```json
{
  "crossSessionInbound": "hold"
}
```

With `hold`, Claude Code displays a notice for a message arriving from one of your other sessions and does not pass it to Claude. That differs from the other two values of `crossSessionInbound`: `"refuse"` throws the message away, and `"accept"` hands it to Claude. If you place the key in your user file, `~/.claude/settings.json`, remember that a value in managed settings or one passed with the `--settings` flag is read ahead of it, and a project's files can still be stricter.